Whether a developer's machine runs Windows, macOS, or Linux, it is on a platform that Claude Code supports. Those three operating systems are the ones Anthropic names for its coding tool. The operating system alone is not the whole picture, since Anthropic also publishes full system requirements for Claude Code that cover the details.